Priya runs a small logistics startup, and her Python chat assistant needs to reach a separate process that offers document tools. Her first attempt scattered connection code through the chat loop, the command parser and the error handler, so every change to one of them risked breaking the link.

What she needs is an MCP client. MCP, the Model Context Protocol, has a server side that offers functionality such as tools, and a client side that lets an application communicate with that server and use what it offers. The client sits between Priya's application logic and the MCP server as a bridge. Her chat loop makes simple method calls on the client, such as `list_tools()` and `call_tool()`, and no longer deals with the details of the underlying connection.